**Why a role change gets refused**

Keisha, the only Primary Owner at a municipal court's IT office, is handing off duties. She tries to step herself down and to promote a returning clerk whose account was shut off. Both changes are rejected.

The **Role** dropdown on the Claude for Government **Users** page refuses anything that breaks its safeguards:

- Nobody can change their own role.
- An Owner can move people between User and Owner but can't grant or remove Primary Owner.
- The only active Primary Owner can't be demoted until a second person is promoted to Primary Owner.
- A deactivated user must be reactivated before promotion to Primary Owner.

Keisha should reactivate the clerk, then promote him to Primary Owner. After that, he can demote her, since she can't do it herself.